**I've been assuming that linking cloud accounts in Anthropic's Verification Portal is the entire job. We did an AWS account for the Cyber Verification Program and a Google Cloud project for user profile IDs. Anything outstanding?**

Yes, one task for each, because the follow-up depends on why you linked.

- **The AWS account, for the Cyber Verification Program:** turn on program access for the linked account. The same step applies when the program runs on a Google Cloud project.
- **The Google Cloud project, for sending user profile IDs:** tell your Anthropic account team which accounts or projects you linked.

The Linked cloud accounts page at https://platform.claude.com/docs/en/manage-claude/linked-cloud-accounts covers turning on program access.